**What `get_forecast` returns in the Ruby MCP weather server**

`get_forecast`, a tool in the Ruby weather server tutorial for the Model Context Protocol (MCP), returns its forecast in two forms. The structured content holds `latitude`, `longitude` and a `periods` list, and each period has `name`, `temperature`, `temperature_unit`, `wind_speed`, `wind_direction` and `detailed_forecast`. The text content formats every period for reading and joins them with `"\n---\n"`. The structured part is built like this:

```ruby
forecast = {
  latitude: latitude,
  longitude: longitude,
  periods: periods.map do |period|
    {
      name: period["name"],
      temperature: period["temperature"],
      temperature_unit: period["temperatureUnit"],
      wind_speed: period["windSpeed"],
      wind_direction: period["windDirection"],
      detailed_forecast: period["detailedForecast"]
    }
  end
}
```